The Client Session in the MCP Python SDK is the actual connection to a Model Context Protocol (MCP) server, and it calls for careful resource management: connections have to be cleaned up properly once the application is done with them. For that reason, the Claude Academy course "Introduction to Model Context Protocol" wraps the session in a custom MCP client class, which takes care of all the cleanup automatically.